Daniel administers a dozen internal Model Context Protocol (MCP) servers written before the protocol had any process for optional add-ons. He is considering freezing everything in case the add-on system breaks servers that already work.

The extension framework from SEP-2133 (Final, created 2025-01-21) gives him no reason to freeze. Extensions are optional capabilities beyond the core protocol, and the framework is purely additive, so the framework itself raises no backwards compatibility concerns with the core specification. When only one party supports an extension, that party MUST either revert to core protocol behavior or, if the extension is mandatory, reject the request with an appropriate error.

The caveat is that individual extensions may have backwards compatibility concerns of their own, so Daniel should assess each extension he adopts separately. SEP-2133 is a historical record, and the current specification governs later changes.